**What makes an agent a specialist**

A dedicated specialist in Claude Managed Agents (beta) is a separate agent definition built for one skill. It has three things of its own: a model, a narrow `system` prompt, and only the tools its job needs. The lead of a multiagent session lists specialists by ID in its roster beside `{"type": "self"}`, the entry for a copy of the lead. Use them when sub-tasks call for different skills. With two agents already created through the Python SDK's `client.beta.agents.create`:

```python
"subagents": {"type": "enabled",
              "predefined_agents": [reviewer.id, test_writer.id, {"type": "self"}]}
```